**Q: What do I do with `other_error` in the Claude for Microsoft 365 add-in's skill load warnings? I remember the error text being in `reason`.**

Earlier versions of the add-in put the error's text there. Now `reason` in the `Bootstrap skill failed to load` record, which goes to your OpenTelemetry collector, holds one of a fixed set of values. `other_error` covers any failure without a value of its own, such as inline `content` that isn't valid base64. Read `exception.type` on the record for the error's name. An entry in your bootstrap endpoint's `skills` array whose `content` and `url` are both missing or empty gets a specific value instead: `spec has neither content nor url`.